**Why OSE student text is not copied word for word**

Copyright is the stated reason that student-facing wording from OpenSciEd (OSE) materials must not appear verbatim in a differentiated science lesson. If a teacher uploads an OpenSciEd lesson to be tiered, Claude is instructed not to copy word for word its investigation instructions, its phenomenon descriptions or its Claim, Evidence, Reasoning (CER) prompts. This instruction comes from `references/science.md`, the science reference of Anthropic's `k12-lesson-differentiation` skill in the anthropics/k12-teacher-skills repository on GitHub.